Between 7 and 21 days after a HubSpot lead is created lies the prime follow-up window, and a lead in that range collects the largest age award, +10. A newer lead, less than 7 days old, collects half as much at +5, and a lead older than 60 days loses 5 points. A 14-day-old lead therefore outscores a 3-day-old one on age. These lead-age values feed the urgency dimension of lead-triage, a skill in Anthropic's Small Business plugin.